A museum's audio-guide team plans a trial of an early-stage Claude capability. Before it starts, the lead wants to settle who may launch and stop the work and who may only watch.

The capability is Dreams, a research preview feature, so the team has to request access. On Claude Models on Google Cloud (Anthropic managed), five IAM permissions cover its routes. Watchers need `roles/claude.viewer`, which includes the read-only pair, as do the User and Admin roles:

```
dreams.get      GET /v1/dreams/{dream_id}
dreams.list     GET /v1/dreams
```

Operators need `roles/claude.user` or `roles/claude.admin` for the rest:

```
dreams.create   POST /v1/dreams
dreams.archive  POST /v1/dreams/{dream_id}/archive
dreams.cancel   POST /v1/dreams/{dream_id}/cancel
```

Stopping a dream is a write action, so a Viewer who tries to cancel one receives HTTP 403. Roles are granted on the Google Cloud project, and some routes might not be available to a given organization.